platform.claude.com/docs/en/about-claude/model-deprecations is the address of Anthropic's model deprecations page, which lists all API deprecations along with recommended replacements. Anthropic announces each Claude model's retirement there before it happens. Retirement is the point at which a model stops being available and requests to it fail. For models that were publicly released, the notice Anthropic gives ahead of that point is at least 60 days.